A math tutoring app wants Claude Haiku 4.5 to reason before answering word problems. The developer borrowed settings from a project on a newer model, where a single dial steered how much the model thought, and is unsure that they carry over.

They do not. That dial is the effort parameter, and Claude Haiku 4.5 does not support it. Effort steers adaptive thinking, the mode of the current lineup (Claude Fable 5.2, Claude Opus 5.6, Claude Sonnet 5.6 and Claude Haiku 5.5), in which the model decides how much to think.

Claude Haiku 4.5 uses manual extended thinking instead. The developer sets `thinking.type: "enabled"` and supplies `budget_tokens`, and leaves effort out of the request. If she prefers adaptive thinking on a Haiku model, Claude Haiku 5.5 offers it.